**Q: I always close my quotes with "we look forward to hearing from you." How does the proposal-builder skill in Anthropic's Small Business plugin end a proposal?**

The skill names that very phrase as the thing to avoid. Its fallback structure closes with "Next step", one sentence that is an actual instruction to the customer. The sample it gives is:

```
Sign below and I'll order the units. Lead time is 3 weeks from deposit.
```

After that comes the signature block, the tenth and last section, which is for both parties and includes dates. When DocuSign routes the proposal for signing, its fields go in the signature block.